**Locating items on a document page**

Marking a table or a signature line on a document requires knowing the pixel dimensions that Claude's coordinates refer to. A developer has that knowledge after converting each page to an image locally and sending the images to the Claude API. Sending the file as a PDF removes it, because the server turns pages into pixels at sizes of its own choosing and the returned positions have no reliable path back. This server-side rasterization is the reason to rasterize PDF pages in your own code.